An arts foundation screens grant proposals with the same few questions and wants a separate answer to each one for its scoring sheet. The proposal PDF is already stored through the Claude Platform Files API, with the upload result in `uploaded`.

In Python, loop over the questions and make one Messages API call per question. Every request holds a single user message with two blocks: the question as text, and a `document` block that references the stored file by `file_id`.

```python
questions = ["Who is the audience?", "What is the timeline?"]

for question in questions:
    response = client.messages.create(
        model="claude-opus-5-6",
        max_tokens=16000,
        messages=[{
            "role": "user",
            "content": [
                {"type": "text", "text": question},
                {"type": "document", "source": {"type": "file", "file_id": uploaded.id}},
            ],
        }],
    )
```

Document content used in messages is billed as input tokens. The Files API requires SDK 0.124.0 or later, needs no beta header, and isn't on Amazon Bedrock or Google Vertex AI.